**Chat and command channel callbacks in `IZoomVideoSDKDelegate`**

`onChatNewMessageNotify`, `onChatMsgDeleteNotification` and `onChatPrivilegeChanged` are the chat callbacks of the Zoom Video SDK's Windows delegate, fired for a new message, a deleted message and a changed chat privilege. The command channel has two callbacks of its own: `onCommandReceived`, which passes the sender and the command string, and `onCommandChannelConnectResult`, which passes a success flag.

```cpp
void onChatNewMessageNotify(IZoomVideoSDKChatHelper* helper,
                            IZoomVideoSDKChatMessage* messageItem) override {}
void onCommandReceived(IZoomVideoSDKUser* sender, const zchar_t* strCmd) override {}
void onCommandChannelConnectResult(bool isSuccess) override {}
```